The `application` user profile fills the gap when an application on Claude Platform has no approved user profile for Enterprise Frontier Safeguards (EFS) and setup took one of two routes. In the first, the Claude Console never asked about your end users. In the second, you used the Admin API to turn EFS on. On either route, you create the `application` profile yourself and follow that with a request for EFS approval of it. This applies to the path where one profile covers the whole application.